**Which file on the host configures the tunnel proxy?**

To change proxy settings for a Claude Platform MCP tunnel (research preview) deployed through Docker Compose with programmatic access, edit `config/mcp-proxy.yaml` in the deployment directory. The container sees that file read-only under another name, `/etc/mcp-gateway/config.yaml`. The `data` folder is attached at `/data` and cannot be modified by this container either, because its mount is written `./data:/data:ro`. Both volumes belong to the `mcp-proxy` service.

```yaml
mcp-proxy:
  volumes:
    - ./config/mcp-proxy.yaml:/etc/mcp-gateway/config.yaml:ro
    - ./data:/data:ro
```